**Q: How do I ask Linear "who am I logged in as", and where does workspace-level info such as the user count live?**

The Linear GraphQL API calls the authenticated user `viewer`. Its fields include `id`, `name`, `displayName`, `email`, `admin`, `isMe`, `teams`, `assignedIssues` and `createdIssues`. The workspace itself is `organization`, with fields such as `urlKey`, `subscription`, `userCount`, `createdIssueCount`, `templates` and `integrations`.

```graphql
{ viewer { id name email admin } organization { name urlKey userCount } }
```

The linear-api skill reference in Anthropic's claude-tag-plugins repository lists two related fields. `users(filter, first, includeDisabled)` returns the workspace's members, and `userSettings` holds your own preferences and notification settings.